**Is EFS storage limited to Amazon S3?**

*Our company runs on Google Cloud, and a colleague told me Enterprise Frontier Safeguards only works with S3.*

Your colleague is mistaken. On Claude Platform, customer-owned storage for Enterprise Frontier Safeguards (EFS, in beta) can be either an Amazon S3 bucket or a Google Cloud Storage bucket.

Whichever provider you use, the bucket becomes usable by workspaces only once **Test setup** passes. That is also the first thing to check if you're creating a workspace and can't select the bucket. When the bucket has passed and you still can't select it, or when the Claude Console doesn't finish creating the workspace, contact your Anthropic account team.